A colleague who uses Claude Code daily may be absent from Claude Code Analytics API results if that usage was not authenticated against your Claude Console organization. Signing in with a Pro, Max, Team or Enterprise plan attributes activity to a claude.ai organization, which this Admin API does not report. The Console-only scope holds for records marked `api` and equally for records marked `subscription`, the two values of the `customer_type` dimension.